"Model Context Protocol" (MCP) is the seventh section of the Claude Academy course "Claude with Google Cloud's Vertex AI". Its lessons cover MCP clients, defining tools with MCP, the server inspector, implementing a client, defining resources, accessing resources, defining prompts and using prompts in the client. The section also has an introduction, a project setup lesson and an MCP review, and it ends with a quiz.